# Questions and answers: plugin file reads under `allowedWorkspaceFolders` in Claude Desktop

`allowedWorkspaceFolders` lists the roots that confine Claude's file tools in Code sessions. Claude's Read, Grep, and Glob tools can read some plugins' install folders outside those roots.

**We haven't set `disableSideloadFlags`. Which plugin folders can Claude read in a local session?**
With the key unset or `false`, Claude can read the folders of plugins and skills delivered by Claude Desktop, plugins that users install from marketplaces, and plugins turned on by the Claude Code managed settings on the device.

**What about sessions over SSH?**
The readable folders there belong to the plugins that Claude Desktop copies to the host.

**Our managed settings turn on a plugin. Does the app version matter?**
It does. A plugin turned on by a Claude Code managed-settings file needs Claude Desktop 4.23118.0 or later. One turned on by a macOS configuration profile for Claude Code, or by an `HKLM` registry policy, needs 5.1231.0 or later.

**Which version covers plugins that users install themselves?**
Where `disableSideloadFlags` is `true`, a plugin that a user installed from a marketplace needs 7.37095.0 or later.

**Claude reports `Path is outside the workspace folders allowed by your administrator`. What comes first?**
The message can appear in a local session when Claude tries to read a plugin's files under `~/.claude/plugins/cache`. If the device's Claude Code managed settings set `disableSideloadFlags` to `true`, update to Claude Desktop 7.37095.0 or later. Should the message persist, turn the plugin on for the device under `enabledPlugins`, after reviewing it, because its hooks then run for everyone who receives those settings.

**Can Claude change files in these folders?**
Its Write and Edit tools are refused there.